An engineer on an Enterprise plan keeps asking Claude to remember which staging database his project uses, yet the note never carries into new threads.

One thing to check is his claude.ai memory setting. In Claude Code Projects (public beta), Claude can read and save project memory, its stored notes about the project, only when memory is on in claude.ai. If it is off, the fix has three steps:

1. Turn on memory in claude.ai settings, on the Capabilities page (`claude.ai/settings/capabilities`).
2. Restart Claude.
3. Start a new thread.

On a Team or Enterprise plan he may be unable to turn memory on himself. In that case he asks an Owner to allow memory for the organization (`claude.ai/admin-settings/capabilities`) or for his role (`claude.ai/admin-settings/roles`), and then he completes the steps.